The Claude Models API object `capabilities.server_tools` arrived on October 6, 2026. With it, both model endpoints began to report whether each model accepts the web search tool and the code execution tool:

```
GET /v1/models
GET /v1/models/{model_id}
```

Acceptance of the code execution tool appeared at `capabilities.server_tools.code_execution`. The top-level `capabilities.code_execution` answered a separate question, namely whether code can call the other tools in a request, so it was not the field for checking that tool.